A graduate student messages her newly set-up bot on Discord and gets back six characters in place of an answer. An hour later a classmate tries and gets a different six.

This is `pairing`, the default DM policy of the Claude Code Discord plugin in Anthropic's claude-plugins-official repository. A sender the plugin does not know receives a 6-character code, and the message they sent is dropped. The bot's owner decides what happens next from the assistant session. With `a4f91c` as an example code:

```
/discord:access pair a4f91c
/discord:access deny a4f91c
```

The `pair` command approves the sender, adds them to the `allowFrom` list and sends a confirmation on Discord, after which their messages pass through. The `deny` command throws the pending code away, and the sender is not notified. She can pair her own code and deny the classmate's.